**If a Claude for Legal skill raises a risk flag or describes what a case held, can I treat that as Anthropic's view of the law?**

No. The README of anthropics/claude-for-legal states that the plugins "do not represent Anthropic's legal positions" and describes them as tools that help lawyers analyze issues. It spells out the kinds of content this covers: a checklist item, a suggested framework, a risk flag, or a characterization of case law or regulatory guidance. Wherever a skill includes one of these, it is an aid to the reviewing attorney's own analysis and "not a statement of Anthropic's view of the law." A risk flag from a skill is therefore input for the attorney to assess.